**The Video SDK iOS Preflight Runbook in the Zoom Plugin**

Anthropic's knowledge-work-plugins repository on GitHub includes a partner-built Zoom plugin, a Claude plugin for planning, building and debugging Zoom integrations. Among its files is the Video SDK iOS 5-Minute Preflight Runbook, found at `skills/video-sdk/ios/RUNBOOK.md` inside the plugin. It is a short set of checks to work through before deep debugging of a Zoom Video SDK integration on iOS. The runbook describes itself as an operational convention that is recommended, not as a required skill file. The entrypoint of the skill is `SKILL.md`.

Its first check concerns the integration surface, meaning which Zoom SDK the app is built on. The app should be a Video SDK custom session flow for iOS and not a Meeting SDK integration. The app's UI and state should accordingly be driven by session events rather than by meeting semantics. Where a wrapper platform is involved, the runbook also requires synchronization checks on the bridge between JavaScript (JS) and native code.

The second check concerns credentials, and it has three parts. The Video SDK app credentials, the SDK Key and Secret, are stored server-side. The session token, a JWT, is generated by the backend. The session fields, which are `sessionName`, `userName` and the role type, are resolved before the app joins.

One caution applies to any SDK or API name involved. The runbook warns that these names can drift by version, and it asks that current names be validated against the docs or the raw docs before release.